ZDR, short for zero data retention, applies to Claude structured outputs in qualified form. Your prompts are not stored, and neither are Claude's outputs. The JSON schema alone is cached, for up to 24 hours since its last use. Strict tool use (`strict: true` on tools) is covered by the same terms because it uses the same grammar pipeline. Restrictions apply to Covered Models.